`loop.add_signal_handler(signum, task.cancel)` turns SIGINT and SIGTERM into a graceful shutdown for a Python `EnvironmentWorker`, the SDK's self-hosted worker for Claude Managed Agents (beta). Cancellation gives the worker a chance to stop its in-flight work item and upload changed memory files before exiting, which is why it is preferred over killing the process. Awaiting the task inside `contextlib.suppress(asyncio.CancelledError)` absorbs the resulting cancellation error:

```python
task = asyncio.create_task(worker.run())
loop = asyncio.get_running_loop()
for signum in (signal.SIGINT, signal.SIGTERM):
    loop.add_signal_handler(signum, task.cancel)
with contextlib.suppress(asyncio.CancelledError):
    await task
```